Detector D4 in the fraud-detection skill of Anthropic's anthropics/healthcare repository needs a mapping between HCPCS codes and ICD-10 codes. It finds one in the Articles, LCDs and NCDs of the Medicare Coverage Database, loaded as `article_x_*`, `lcd*` and `ncd_*`. The files come from downloads.cms.gov as three rolling exports named `current_article`, `all_lcd` and `ncd`, packaged zip-in-zip. In the skill's reference guide, this source is listed under the kind `mcd-coverage`.